Two engineers on a hotel group's concierge bot disagree. One says scripting the room and restaurant lookups will cut costs, and the other suspects the setup work will eat the gain.

Either could be right about programmatic tool calling on the Claude API, which lets Claude call tools from code in a code execution container (`code_execution_20260120` or later). It adds a small fixed overhead for container startup and script generation, in exchange for large savings on tool-result tokens and model round trips. Workload shape decides whether the trade is worthwhile.

A measurement settles it. They take a representative sample of guest conversations and run it twice: once with `"allowed_callers": ["code_execution_20260120"]` on the lookup tools, which permits calls from code, and once without `allowed_callers`. Comparing billed input tokens across the two runs tells them whether to enable it broadly.